Nine areas determine a life sciences organization's starting point for AI, according to Anthropic. Some concern leadership and people: executive commitment, change management, cross-functional collaboration, and budget and resources. Others concern systems and experience: data infrastructure, technical capabilities, and AI and ML maturity. The remaining two are regulatory and compliance readiness, and validated data and IP governance. Together these make up the Life Sciences AI Adoption Index in the Enterprise AI Transformation Guide for Life Sciences.